**Decision guide: who fixes a failed Claude API span delivery?**

The Claude API exports OpenTelemetry spans to a *destination*, a saved OTLP endpoint together with the credentials for it. When a delivery fails, the error text gives a likely cause, and the cause suggests which person to ask first.

*Ask the admin who configured the destination* when the endpoint answers with one of these statuses:

- Status 401 or 403 usually comes from a wrong authentication header.
- Status 404 usually comes from a wrong path in the **OTLP endpoint URL** or the **Traces endpoint URL**.

*Ask whoever runs DNS for the endpoint's hostname* about two errors that look alike but differ:

- "Invalid address" suggests that the hostname doesn't exist, or that it doesn't resolve to a public IP address.
- "Temporary DNS failure" says that the lookup itself failed, for example because the hostname's DNS server returned an error.

*Ask whoever runs the network path or proxy* about transport errors:

- "Connection failure" means that the API couldn't connect to the endpoint.
- "TLS failure" indicates a TLS problem, and the endpoint's certificate is one possible source.
- "Timeout" means that no response came in time.

*Ask the operator of the collector or observability service* about the remaining HTTP errors:

- Status 408, 429, or any 5xx suggests that the endpoint was overloaded, rate-limited the requests, or had an error of its own.
- A 4xx status other than 401, 403, 404, 408, or 429 suggests that the endpoint refused the request, perhaps because of its size or format.

These are likely causes, so treat each one as the place to begin looking.